The intent list in a Claude ticket router is the set of user intent categories, the labels that describe what a customer is asking for. Claude's effectiveness at routing support tickets is directly proportional to how well-defined the system's categories are, which makes a clear list crucial. Intent does not settle every routing decision, however. Urgency, customer type, SLAs (service level agreements) or language might also affect where a ticket goes and how it is prioritized, so the design of the automated system should take those criteria into account too.